**One lowercase letter silences the automation**

Kwame, a student, wants Prettier to run whenever Claude Code changes a file. His settings look right to him, yet the command never starts. He typed the tool names as `edit|write`.

He is using a hook, a shell command that Claude Code runs on an event, and its `matcher` pattern is compared with the tool name. Matchers in Claude Code are case-sensitive, so `edit|write` doesn't match tools named `Edit` and `Write`. When a hook doesn't fire, check that the matcher pattern matches the tool name exactly. The corrected configuration is:

```json
{
  "hooks": {
    "PostToolUse": [
      {
        "matcher": "Edit|Write",
        "hooks": [{ "type": "command", "command": "f=$(jq -r '.tool_input.file_path') && npx prettier --write --ignore-unknown \"$f\"" }]
      }
    ]
  }
}
```